Accept Edits mode is a Claude Code permission mode that auto-approves file edits and a fixed set of filesystem Bash commands for paths in the working directory. The set includes commands like `mkdir`, `touch`, `rm`, `mv`, `cp` and `sed`. On the user's computer, Claude Code still prompts for other Bash commands that aren't read-only and for paths that are out of scope.